After editing several files in a Claude for Legal plugin, a solo practitioner who codes on the side wants some assurance that she has not broken the structure that lets the plugin load. The repository, Anthropic's anthropics/claude-for-legal, includes tools for this, and its contributing guide asks contributors to "Run the validators." There are two scripts:

```
scripts/validate.py
scripts/lint-tool-scope.py
```

The guide says these check the structural invariants that the plugin loader depends on, meaning the properties of a plugin's structure that the loader relies on holding true. She runs both scripts on her changes. The step is one of the guide's workflow notes, alongside reading the plugin's `CLAUDE.md` before editing a skill, bumping the plugin version on a material change and leaving the shared guardrails in place.